**Briefing: orchestration and effort in the Bedrock agent data source**

*Subject.* The `anthropic_beta_bedrock_agent` data source in the Anthropic Terraform provider reads a Managed Agents agent on Amazon Bedrock. The provider is in public beta, and Anthropic warns that breaking changes may require updates to a configuration. This briefing covers two read-only areas, `multiagent` and `model.effort`.

*Multiagent orchestration.* The `multiagent` attribute is null when the agent is single-threaded. Its schema has one nested attribute, `coordinator`. The coordinator's `agents` list holds the agents that it may spawn as session threads, and each one is resolved to a specific version.

*What a list entry contains.* Every entry of `multiagent.coordinator.agents` wraps an object named `agent`. That object has two fields, `id`, a String, and `version`, a Number. The fields therefore sit at `multiagent.coordinator.agents.agent` in the schema, one level below the list entry.

*Effort.* The `model.effort` attribute describes how hard Claude works on each inference call. It is always present, and it is resolved to the per-model default at save time when none was supplied. In Terraform it takes the form of a nested object, not a string, with one attribute for each level: `low`, `medium`, `high`, `xhigh` and `max`. No inner fields are documented for these five attributes.